Because a client bears legal consequences once a document is filed with a court or agency or sent to the client or an opposing party, a student draft may not leave a law school clinic on the student's say alone. Review, edits and sign-off must first come from a licensed supervising attorney, and the header labeling the draft as AI-assisted stays on until then. "Do not send or file this draft without supervisor approval," reads the warning in the output of `/legal-clinic:draft`, a skill in Anthropic's claude-for-legal repository.